**Which of my Claude calls do the thread data terms actually cover?**
*Our service mixes one-off `/v1/messages` calls with long agent loops. Only the loops use message threads. What determines where the thread retention rules kick in?*

The `thread` parameter determines it. The data handling terms for message threads, a beta Messages API feature that keeps a conversation on the server between turns, apply to `/v1/messages` requests that include `thread`. That covers a request carrying this field, for example:

```json
"thread": {"type": "create"}
```

For your agent loops, the terms are: not eligible for zero data retention (ZDR), not eligible for HIPAA, and thread contents deleted no more than 1 hour after the thread's last use. Running those loops does not affect your use of other ZDR eligible features.